**All my Claude Managed Agents code uses `anthropic.Anthropic()`. What setup changes if I add the session tool runner?**

The pattern moves you to the async client. The session tool runner, which runs allowed custom tool calls and sends their results, is set up in Python like this:

```python
from anthropic import AsyncAnthropic, beta_async_tool

@beta_async_tool
async def run_tests(test_path: str) -> str:
    return "All 42 tests passed."

client = AsyncAnthropic()
runner = client.beta.sessions.events.tool_runner(session.id, tools=[run_tests], max_idle=None)
```

The session ID goes first, followed by `tools` and `max_idle=None`. Your companion event loop, which sends the `user.message`, shows agent messages and answers confirmations, is also written with the async client. Install the latest SDK, because an older runner can run a denied call.